**Framework-aligned compliance reporting for agentic AI activity**

Compliance reporting aligned to frameworks such as EU AI Act, AIDA, PCI, SOX, HIPAA, GDPR, and CPRA helps security and compliance teams demonstrate oversight of AI-driven activity. Among the Claude Compliance API integrations, IBM Guardium offers this reporting along with continuous audit workflows, customizable policies, and ready-to-use templates. Its focus is monitoring how agentic AI systems access and use data, and helping keep autonomous activities inside approved security boundaries. Anthropic's Compliance API is open to Claude Platform customers and Claude Enterprise plans.